**The Contract Review workflow with `/review-contract`**

The Contract Review workflow in Anthropic's Legal Productivity Plugin centers on one command:

```
/review-contract
```

After running it, the user uploads the contract and supplies context, such as which side they represent, the deadline and the areas to focus on. The plugin returns a clause-by-clause analysis marked with GREEN, YELLOW and RED flags. For the items flagged YELLOW or RED, it also gives specific redline language, meaning proposed edits to the contract wording. Licensed attorneys should review AI-generated analysis before it is relied upon for legal decisions.